**Who repository skill discovery is for**

Repository skill discovery in Claude Managed Agents (beta `managed-agents-2026-04-01`) fits teams that already write skills for Claude Code. Those teams keep each skill at `.claude/skills/<skill-name>/SKILL.md`, versioned beside the code it describes. Mounting the GitHub repository in a session makes the same skills available to the agent. The other route is to upload every skill to the Skills API and pin versions on each agent, which repeats work already done and drifts from the repository the moment someone edits it. The feature requires an Anthropic-hosted `anthropic_cloud` environment.